Choosing the right work matters more than grinding through all of it, in the view of Zapier's product marketing lead. Asked whether a new AI tool had changed what it means to be good at his job, Joe Stych replied that "It's less about doing the reps and more about knowing which reps to do." The tool in question was Anthropic's Claude Cowork, discussed in a customer Q&A with Zapier staff.